Hosting is still undecided for a startup's tabletop role-playing companion, which condenses months of campaign notes before each game night. The prototype already checks how large the notes are before calling Claude, and the founders want a shortlist of platforms where that check places no limit on model choice.

The check is Messages API token counting, an estimate of a message's input tokens. It works with all models on six platforms:

- Claude API
- Amazon Bedrock
- Claude Platform on AWS
- Claude Models on Google Cloud (Anthropic managed)
- Claude Models on Google Cloud (Google managed)
- Microsoft Foundry

One similarly named platform stays off the shortlist. Amazon Bedrock (bedrock-runtime) offers counting through Amazon Bedrock's `CountTokens` API for only Claude Opus 4.6, Claude Opus 4.5, Claude Sonnet 4.6 and Claude Haiku 4.5. Token counting is also not available for Managed Agents.